Week-over-week movers, on the Trend panel of the morning-plant-pulse dashboard in Anthropic's Claude for Manufacturing plugin, compare the seven production days ending on the report day with the seven before. Only `data_complete` records count. All four metrics are covered: output against plan, OEE (overall equipment effectiveness) by component, downtime minutes and scrap dollars. Each mover gives the metric, last week's value, this week's value, the change, and how many days of seven each side rests on, such as "5 of 7 days". If the earlier window has no complete record, the movers are skipped and the page says why.